A Claude Desktop sign-in test is one of the checks that the Claude Code communications kit lists for admins to complete before announcing a rollout. The sign-in should be tried on at least one machine inside the company's own environment. If the rollout also offers the terminal route, the install command should be tested as well:

```
curl -fsSL https://claude.ai/install.sh | bash
```

The test exists to catch proxy or firewall issues before 200 people hit them.